When one API call may stay open for many minutes, timeout values chosen for quick replies, the way output is streamed, and the waiting indicator on a user's screen all have to be revisited. Calls of that length happen on hard tasks at higher effort settings with Claude Fable 5. For that reason, pre-migration work for Claude Fable 5 covers three items: progress indicators shown to users, streaming, and client timeouts.